**Session said `budget_reached`, I removed the budget, and all I got was another idle event. Shouldn't it have started running?**

Only if something paused at the budget was still waiting. In Claude Managed Agents (beta), raising or removing the budget starts nothing when there is no paused dynamic workflow run, no paused thread, and no unread ending notice (the notice the agent takes a turn on after a run ends). In that case the session sends a new `session.status_idle`, this time without `budget_reached`.

A notice that your own interrupt is holding doesn't count as waiting, so the budget update won't start work on its account. To follow up on a run that ended after an interrupt, send a `user.message` or read the run's `result` yourself.